**Q: Isn't a message's `content` always either a string or an array of blocks? The TypeScript compiler disagrees when I handle a `BetaMessageParam` in the Claude SDK v1.**

That assumption held in earlier versions. In `@anthropic-ai/sdk` v1, which sends API version `2026-10-21`, `BetaMessageParam` is a union of user, assistant, and system types, and `content` is optional on the beta system type. A value that isn't a string can therefore be `undefined`, so test for the array directly:

```typescript
// Before
const types =
  typeof message.content === "string" ? [] : message.content.map((block) => block.type);

// After
const types = Array.isArray(message.content) ? message.content.map((block) => block.type) : [];
```

Watch your type annotations as well. The indexed type `BetaMessageParam["content"]` now includes `undefined`. Where you mean the content of a user or assistant message, annotate with `BetaMessageContentParam`.